**Reference: the 15 tools of the Revolut X plugin for Claude**

The Revolut X plugin, which connects Claude to a user's crypto exchange account and to live market data, lists 15 tools on its Claude marketplace page. They can be sorted into three groups.

| Group | Count | Tools |
|---|---|---|
| Orders and balances | 5 | `revx_get_balances`, `revx_get_active_orders`, `revx_get_historical_orders`, `revx_get_order`, `revx_get_order_fills` |
| Market data | 6 | `revx_get_currencies`, `revx_get_pairs`, `revx_get_tickers`, `revx_get_candles`, `revx_get_order_book`, `revx_get_all_trades` |
| Remaining tools | 4 | `revx_get_transactions`, `revx_get_transaction`, `revx_get_sub_accounts`, `revx_get_trading_volume` |

Within the first group, one tool is named for balances and four are named for orders. Two of those four use the plural form, `revx_get_active_orders` and `revx_get_historical_orders`. The other two use the singular, `revx_get_order` and `revx_get_order_fills`, where a fill is an executed trade that completes part or all of an order.

The market-data group is the largest, with six tools. One name in it is easy to misfile: `revx_get_order_book` contains the word "order", yet it belongs with tickers, candles and trades as market data and is not one of the order and balance tools.

Among the last four tools, `revx_get_transactions` and `revx_get_transaction` differ by a single letter, and each is listed separately. The other two are `revx_get_sub_accounts` and `revx_get_trading_volume`. Adding the groups gives five plus six plus four, which is the full list of 15.